**The Connectors list in the Claude Console: why an entry or its test button is absent**

**Connectors**, on an OAuth app's **Settings** tab, is where you test beta sign-up from your connector. A connector can be missing or lack a test button when:

* Your Claude account lacks Console Admin or a role that manages the listing.
* The listing is unpublished, isn't **Verified**, or has more than one server address.
* **Authentication requirement** isn't **Always required**.
* The connector displays a form in Claude before connecting, such as a region picker, a server URL field, or another required field. This form also stops the **Continue with Claude** dialog box from appearing.